**Q: We've concluded our original aim simply isn't achievable. What does the Bio-Research plugin's problem inversion reference suggest for that?**

That situation calls for Strategy 2, Comparable Goal Substitution, in the Problem Inversion Strategies reference of the plugin's scientific-problem-selection skill. The strategy is meant for existential threats to a project, defined as cases where the original goal cannot be achieved. Its approach is to pursue a goal that is different from the first but equally valuable. The reference pairs this with a change in mindset. It labels "I failed to do X" as the wrong way to see things, and "The world needs Y instead, which I CAN do" as the right way.